**Checking token counts on real requests before adopting Claude Sonnet 5.6**

To see what a model switch does to consumption, compare usage across several complete requests. Every migration to Claude Sonnet 5.6 includes that comparison, no matter the starting model. Four starting models should expect the numbers to rise for text and for images: Claude Haiku 4.5, Claude Sonnet 4, Claude Sonnet 4.5, and Claude Sonnet 4.6. For them, the checklist adds a step to budget for more text and image tokens and to revise code that rescales image coordinates.